Review season has kicked off and an employee needs a self-assessment template. A manager has to write a review of a direct report, or get rating distributions and promotion cases ready for calibration. A reviewer has vague feedback and wants it restated as specific behavioral examples. Each of these is a use case listed in the description of `performance-review`, a skill in the human-resources plugin that Anthropic publishes in its anthropics/knowledge-work-plugins repository.